**How do I add a new version to a skill with the Claude API? I'm new to this and can't work out which request to send.**

Use the Claude API's Create Skill Version endpoint. It is a POST request to the versions path under the skill:

```
POST /v1/skills/{skill_id}/versions
```

The part in curly braces, `skill_id`, is a path parameter, meaning a placeholder in the URL that you replace with the identifier of the skill you want to add a version to. The request creates a new version of that skill. Pay attention to the HTTP method, because the same path also serves List Skill Versions when it is called with GET. POST on this path creates a version, while GET on it lists the skill's versions.